**I run security for our MCP tunnels and want to track CA certificate changes. Which compliance events cover that, and do they include a fingerprint?**

Two activity types in Anthropic's Compliance API cover this, both returned by `GET /v1/compliance/activities`. `tunnel_certificate_added` records that an inner-TLS CA certificate was added to a tunnel. `tunnel_certificate_revoked` records that an inner-TLS CA certificate was revoked from a tunnel.

The two share the same shape. Each includes `certificate_id` for the certificate and `tunnel_id` for the tunnel. Each can also carry `certificate_fingerprint`, but that field is optional and nullable, so it may be missing or `null`. Key your tracking on `certificate_id` and `tunnel_id`, and store the fingerprint when it appears.